Your key does not encrypt the data that Anthropic stores for you directly. That job belongs to data keys, and your key's role is to encrypt, or wrap, them. Each time stored data is written or read, your key management service (KMS) is asked by Anthropic to wrap a data key or unwrap one. A key that encrypts other keys in this way is doing envelope encryption, which is how customer-managed encryption keys (CMEK) work.